During regulatory classification, the `aia-generation` skill in Anthropic's claude-for-legal repository has Claude check for transparency obligations that apply regardless of an AI system's risk tier. Its examples are disclosure that a user is interacting with AI, labeling of AI-generated content, and notice to people subject to automated decisions. If the company is a builder providing a general-purpose or foundation model, Claude also checks which provider-level obligations apply, such as technical documentation, training data transparency, copyright compliance and systemic-risk testing.